The operations manager of a retailer wants an automated agent to solve customer problems the way her company directs, and to ask when a shopper leaves out a detail. ASAPP's GenerativeAgent, an automated customer service agent powered by Claude, is built around the first need: ASAPP allows companies to instruct GenerativeAgent on how to help solve customer problems. Anthropic's case study gives this as the reason alignment matters to ASAPP, using the word for a model keeping to defined parameters. The case study says Claude makes the task easier in two ways. It follows instructions from business users, and it engages customers naturally with clarifying questions when GenerativeAgent needs more information. No particular Claude model version is named for this behavior.